`arxiv_search.run` executes a LangChain tool directly, in the same way the agent would. In the Claude Cookbook tutorial "Claude RAG agents with LangChain v1" (March 14, 2024, Python, langchain 0.1.11), `arxiv_search` is a function decorated with `@tool` that searches a Pinecone index of arXiv paper chunks. The `tool_input` argument is a dictionary keyed by the function's parameter name, `query`. The call returns the raw text of the retrieved chunks.

```python
print(arxiv_search.run(tool_input={"query": "can you tell me about llama 2?"}))
```